A recruiter who wants Claude to work from Greenhouse data, whether to prepare a daily brief, lay out the week's interviews or report a candidate's status, can add the Greenhouse plugin from the Claude marketplace on claude.com. The same plugin handles debriefs with confirm-first notes and stage moves, reviews of the pipeline and of sources, an access check, and scorecard drafts built from notes the recruiter wrote. For most of these jobs, the result appears as a page.